**Q: I'm new to this and I've rewritten my prompt a dozen times trying to get Claude through a browser workflow. Is there any alternative to describing every step in words?**

There is. Anthropic's May 13, 2026 guide to computer and browser use describes a "show, don't tell" pattern. Instead of iterating on text prompts, you record yourself performing the task, capturing screenshots, actions and optionally voice narration at each step. When Claude later executes the same workflow, you replay that demonstration to it as context. The recording becomes a reusable specification that Claude can follow while adapting to differences in the live UI. Anthropic uses this pattern internally in Claude in Chrome, where it is called "Teach Mode".